A platform engineer at an architecture firm is drawing a diagram of where text typed into Claude Enterprise ends up. The firm uses its own encryption key, and he has drawn the box used to find a project by name inside the boundary that key protects.

That box belongs outside it. With customer-managed encryption keys (CMEK) on Claude Enterprise, search boxes that look items up by name, such as projects, artifacts, or members, put the typed terms in the request URL. This happens on the web and in the apps. Because the terms travel in the URL, they might be recorded in logs that the firm's key doesn't cover.

His corrected diagram should show two things separately. Project attachments and artifact content in conversations and the **Artifacts** tab are encrypted with the firm's key, while the words someone types to find a project or artifact by name might be logged outside it.